Patterns in Claude Code's `sandbox.excludedCommands` setting select commands that run outside the Bash sandbox, with no limits on file writes or network connections. Write each one as narrowly as the program allows. The risk comes from a two-step sequence: Claude can edit a script or a Docker Compose file first, then run it unsandboxed through the excluded command. Because excluded commands go through your permission rules and permission mode, that run can happen without a prompt.